Jonas runs a nightly job that sends very long transcripts to the Claude API through Anthropic's command-line tool. His script checks why each response ended against a fixed list of values that he wrote in June 2026, and it files anything unknown under "other".

That value is the stop reason, which states why a response stopped. Version 1.20.0 of the `ant` CLI, released on 2026-07-23, added a new one: `model_context_window_exceeded`. As its name says, it concerns exceeding the model's context window, which makes it relevant to a job with long inputs. Jonas should update to `ant` CLI 1.20.0 or later and give his script its own branch for that exact string, in lowercase with underscores. Versions up to 1.19.0 (2026-07-22) came before the stop reason was added to the CLI.